**Inspecting a tool call that was cut off**

When a response from the Claude API's beta Messages endpoint stops in the middle of a tool call, the input written so far is available as the string `partial_json`, alongside `name` and `tool_use_id`. Parsing it may fail, since it can be empty or invalid JSON. These fields belong to three item types in the `incomplete_content` array: `incomplete_tool_use`, `incomplete_server_tool_use` and `incomplete_mcp_tool_use`, the last of which also gives `server_name`. Unfinished text arrives instead as `incomplete_text` (`text`, `citations`), and unfinished thinking as `incomplete_thinking` (`thinking`).